Schema design for Claude API structured outputs should account for every reply Claude could need to give. Wherever the prompt permits a missing value, the schema should accept `null`. Resending rarely helps if the input lacks a required value or falls into a case the schema cannot express, so such a request is better logged or passed to a person. A field that may be absent from the input can be written like this:

```json
{ "isbn": { "type": ["string", "null"] } }
```